**Two skills and two commands for persistent memory**

Signing in and checking that things work are handled by a pair of commands, `/login` and `/status`. Guidance on using memory well and help with setup come from a pair of skills, named `kemory` and `kemory-setup`. These four items are included together in one Claude marketplace plugin that provides memory across sessions via Kemory, the Kemory Plugin.